Organization instructions are org-wide guidance for how Claude should work, available on Claude Team and Enterprise plans. An owner of the organization is the person who can set them. They apply across a member's conversations, tasks and Code, and they operate alongside the instructions that the member has written personally. For Claude Cowork, they form an optional third level beyond the user's Instructions for Claude and Project instructions.